**Q: How many charts for initiating-coverage Task 4, and which can't be skipped?**

Task 4 (Chart Generation) of the initiating-coverage skill in anthropics/financial-services requires at least 25 charts. You may add 1-10 optional ones, bringing the total to as many as 35. Four of the required 25 are marked mandatory:

- chart_03, Revenue by Product, a stacked area chart
- chart_04, Revenue by Geography, a stacked bar chart
- chart_28, DCF (discounted cash flow) Sensitivity, a heatmap
- chart_32, Valuation Football Field, a horizontal bar chart

The Task 4 instructions describe these four as critical for the valuation and financial analysis sections of the equity research report, and the success criteria require that their presence be verified.